`ultrathink` is a word typed in the Claude Code terminal to raise a turn to xhigh effort on supported models, and it does not have to be entered before the turn begins. When a user types it while Claude is already working, Claude Code applies the higher effort to the remainder of that turn, leaving the session's effort setting unchanged.